A graduate student named Tobias maintains the data-cleaning code for his ecology lab. Before borrowing someone else's automation script for Claude Code, he wants three things: the script itself, the configuration that switches it on, and an account of what could go wrong.

In the `claude-code/hooks/` directory of the GitHub repository anthropics/claude-code-playground, every hook example gets its own folder, and each folder is described as holding those pieces:

- the hook script or scripts;
- the `settings.json` snippet that registers the hook with Claude Code;
- a README based on the repository's `_template/README.md`.

The README explains what the hook does, why its authors wrote it and what to watch out for. Tobias can read it for purpose and cautions, then check the script and the snippet. He should keep in mind that the repository shares these as team members' personal setups, as-is, and not as recommendations.